An unknown caller, a shortened URL or a suspicious message raises the same question: is it safe to call back, click through or answer? One Claude marketplace listing says its plugin can give an instant scam verdict, details of who owns a domain and a risk level before the user takes any of those steps. That listing belongs to the Malwarebytes plugin for Claude.